**The "No seat assigned" option on Claude Enterprise plans**

"No seat assigned" is a setting for members of a Claude Enterprise organization. Selecting it takes away that person's access to Claude for the time being while leaving them in the organization. It is meant for contractors and for team members whose need for Claude comes and goes. The option appears in the dropdown under **Tier** in Organization settings > Members, and access returns once a seat is assigned to the member again.